**Q: We maintain an MCP SDK and full support is out of reach this year. What would the middle tier ask of us?**

Tier 2 (Commitment to Full Support) in the Model Context Protocol (MCP) SDK tier system requires:

- an 80% conformance test pass rate
- new protocol features implemented within 6 months
- issues triaged (labeled and judged valid or not) within a month
- critical bugs, meaning `P0` issues, resolved within two weeks
- at least one stable release
- basic documentation that covers core features
- a published dependency update policy
- a published plan toward Tier 1, or an explanation for remaining Tier 2

The last item means an SDK can stay at Tier 2 as long as its maintainers publish their reasons.